**Q: Product rebranded our tool. Can I edit `name` in `SKILL.md` and ship that as the next version of the same custom Agent Skill?**

No. On the Claude API, uploading a new version can't rename a custom Agent Skill. The `name` in the YAML frontmatter of the new version's `SKILL.md` has to match the Skill's existing name. If the Skill was created with `name: ledger-check`, every later version must also say `name: ledger-check`.

New versions are for updating the Skill's files. Each one is a complete snapshot, so upload the whole bundle with the name unchanged. A bundle can instead be uploaded as a separate Skill with `client.skills.create` in the Python SDK, which gives it its own `skill_id`.